An architect's assistant captures a wall-sized display and sends the images along at full size, on the assumption that anything too big gets shrunk on the way in. With the computer use toolset `computer_toolset_20260801`, that assumption fails: a screenshot or zoom image beyond the model's image limits is rejected with a validation error, not downscaled.

Resizing belongs to the application. Every model that supports the toolset accepts up to 2,576 pixels on the long edge and 4,784 visual tokens in total, computed as `⌈width / 28⌉ × ⌈height / 28⌉` (approximately 3.75 megapixels). The developer shrinks each capture to fit before returning it in a `tool_result`, and treats zoom images the same way.

She also keeps the scale factor. Claude's coordinates refer to the resized full-display screenshot, so the application scales them back to screen space before clicking.